**So once I've built a campaign with the Intuit Mailchimp plugin in Claude, I need a Mailchimp account to actually get it out to people. Have I understood that correctly?**

You have. The Claude marketplace listing for the Intuit Mailchimp plugin describes sending as a step that runs through a Mailchimp account. When the campaign is ready, you either connect a Mailchimp account that you already have or create a new one. That account is how you import the campaign's assets and reach your audience. In the listing's words: "Ready to send? Simply connect or create a Mailchimp account to import your assets and reach your audience." People without an existing account therefore have a route too, which is to create one at that point.